**Q: My custom Agent Skill zips down to 12 MB, though the folder is about 45 MB on disk. No single file is huge, so I'm under the cap, right?**

A: That bundle is too large. The Claude API limits a custom Skill upload to 30 MB, and the figure is measured uncompressed, across all files combined. Your 45 MB folder is what counts, not the 12 MB archive, and the modest size of each file doesn't help because the limit applies to the total.

You can upload a Skill as a zip archive or as individual file objects, and the size requirement is the same for both. Add up `SKILL.md` and every supporting script and resource at full size, then trim the bundle until the total is under 30 MB.